# How to pilot Claude Commerce Agents on your own systems

Claude Commerce Agents, in the GitHub repository `anthropics/commerce-agents`, connects to a business through a backend interface: `StorefrontBackend` for the shopping agent and `MerchantBackend` for the merchant agent. These steps follow the README's advice to start small.

1. **Read `docs/backends.md`.** The guide walks through identity and credentials, ordered flows, checkout, products with options, and figures your platform cannot supply.
2. **Write backend methods as server-side calls.** Each method calls your service with the credential your host holds for the session, and the model reads only the result. When a flow's steps must happen in a fixed order, the backend is the place that enforces the order.
3. **Implement the minimum.** For a shopping pilot, build search and product details and stub everything else. A stub returns an unavailable result and leaves the prompt bytes unchanged. For a merchant pilot, build the eight read methods and make the writes refuse, so that digests and metrics run without any write path.
4. **Turn off systems you lack entirely.** A referral surface with no cart, or a business with no order tracking, sets the matching `enable_*` switch off. That removes the system's tools, prompt lines and grounding rule on every path. Move the flows that depend on it to `skills/_staged/`. The merchant config offers the same switches for listing edits, inventory, pricing and campaigns.
5. **Set the identity.** `brand_name`, `assistant_name` and `brand_voice` are available on either agent's config.
6. **Extend once the basics work.** A new flow is a directory containing a `SKILL.md`, placed under either agent's `skills/` folder. Domain-specific UI is written as a `PresentationExtension`, and the example verticals ship seven of them.